**How to find your way into Zoom Video SDK for Android with the Zoom plugin's reference map**

The Zoom plugin for Claude, a partner-built plugin in Anthropic's knowledge-work-plugins GitHub repository, carries an Android Reference Map inside its video-sdk skill. The map is a brief list of documentation links and API topics for the Android version of Zoom's Video SDK (software development kit). It can be used in three steps.

**Step 1: Choose the link that fits the question.** The map calls its two links docs anchors, and they sit on different hosts.

| Need | Anchor |
|---|---|
| Getting started and integration | https://developers.zoom.us/docs/video-sdk/android/ |
| API surface index | https://marketplacefront.zoom.us/sdk/custom/android/index.html |

A developer who is adding the SDK to an app for the first time would open the developers.zoom.us link. Someone who wants to survey the available API would open the marketplacefront.zoom.us index.

**Step 2: Match the question to a focus area.** Five areas are singled out for attention. A question about joining a session belongs under session lifecycle and join context. Audio or video work points to the audio/video helpers, while a question about the people in a session points to the participant/user helpers. Sharing, chat and commands fall under share/chat/command channels. The last area listed is raw data interfaces and delegates.

**Step 3: Keep the size of the reference in mind.** According to the map's crawl summary, 650 reference pages were crawled, compared with 23 docs pages (22 markdown files persisted). The five areas give a developer a short list of topics to hold against that much larger body of reference pages.